To get a prototype ready for a music-lesson startup, Elena copied a sample React Native project out of the Zoom Video SDK sources into her own folder. Now Metro, the React Native bundler, fails to resolve the video package.

Her copy still carries this dependency line:

```json
"@zoom/react-native-videosdk": "../"
```

That is a local relative dependency, which points at the parent folder. The Zoom plugin's React Native Video SDK setup guide, part of a partner-built plugin in Anthropic's knowledge-work-plugins repository on GitHub, warns against keeping it in a copied project unless the parent package exists at that exact location. In Elena's new folder it does not.

The guide says to pin or install a concrete version to avoid Metro resolution failures, and its example is `@zoom/react-native-videosdk@2.4.5`:

```bash
npm install @zoom/react-native-videosdk@2.4.5
```

Version 2.4.5 is only the guide's example of a pinned release.